A developer at an online tutoring company is configuring Anthropic's enterprise safeguards for a homework helper that runs Claude on Amazon Bedrock. She reached Anthropic's pages on storage and keys, but the steps refer to Claude Console screens that she isn't using.

The mismatch is expected. Anthropic's other pages on Enterprise Frontier Safeguards (EFS) describe the Claude Console, while EFS on Amazon Bedrock, in beta, is set up through AWS. The instructions that fit her deployment are in AWS's setup guide:

https://docs.aws.amazon.com/bedrock/latest/userguide/anthropic-efs-enterprise-data-controls.html

That guide is for more than the initial setup. On Bedrock it is also the one to follow for storage, for keys, and for Safety Cases. She sets the Console-based pages aside for those three topics and works from the AWS guide, including when she connects the company's own Amazon S3 bucket, the step that makes EFS live.